**Which beta header does the ZDR marking call take? My Python update returns 400 even though the list download worked.**

The update needs `anthropic-beta: platform-efs-attestation-2026-11-05`, and a missing header is one cause of `400`. The SDK and CLI send this beta for you on the eligibility list requests, but when you mark a user profile as eligible for zero data retention (ZDR), you pass it yourself. In the Anthropic Python SDK:

```python
client = anthropic.Anthropic()

profile = client.beta.user_profiles.update(
    "uprof_011CZkZCu8hGbp5mYRQgUmz9",
    policy_attestations={
        "efs_edc_20261119": {
            "type": "list",
            "eligibility_list_id": "elst_011CZkZEw1jJdr7oATSiWoB2",
        },
    },
    betas=["platform-efs-attestation-2026-11-05"],
)
```

Replace both IDs with your own. Don't add any beta whose name starts with `user-profiles-`. To read the mark later, retrieve the profile with the same beta header.